Apple Health access in Claude on iOS (beta; Pro, Max and Ultra plans; US only) covers six read-only categories, with the user's permission:

- **Activity:** steps, distance, flights climbed, active calories, exercise minutes, move and stand hours.
- **Workouts:** type, duration, distance, heart rate data, calories burned.
- **Vitals:** heart rate, resting heart rate, heart rate variability (HRV), blood pressure, respiratory rate, blood oxygen.
- **Body measurements:** weight, height, body mass index, body fat percentage.
- **Sleep:** total sleep time, sleep stages, time in bed, sleep efficiency.
- **Nutrition:** calories consumed, macronutrients, water intake, and micronutrients if tracked.